Registrants is a small Zoom Events endpoint group in the granular OAuth scopes reference of the partner-built Zoom plugin (Anthropic's knowledge-work-plugins repository on GitHub). It contains two endpoints, both with read scopes. "List registrants" is paired with `zoom_events:read:list_registrants`, and "List session attendees" is paired with `zoom_events:read:list_session_attendees`. Each one also has an admin version:

```
zoom_events:read:list_registrants:admin
zoom_events:read:list_session_attendees:admin
```